**Q: Our Owner made a setup token for the MCP tunnel on Monday with the defaults, and I'm deploying Thursday. Still good?**

It will have expired. In Claude Enterprise, an MCP tunnel setup token lasts 1 day unless the Owner selects 7 days under **Expires in**. Ask for a new one: in claude.ai the Owner goes to **Setup tokens**, clicks **Create setup token**, names it, and copies it immediately, since it's displayed just once.

Treat it as a powerful credential. Whoever holds it can add or revoke a certificate authority (CA) on the tunnel. Also confirm that you need one at all. If you're using your own certificates, meaning either your own server certificate or your own CA, the Owner skips the setup token.